Spending more tokens doesn't always buy accuracy in computer use. On Claude Sonnet 4.6 and Claude Opus 4.6 with the `computer_20251124` tool (beta header required), Anthropic's internal benchmarking suggests that the `max` level of `effort` raises token cost with no accuracy gain on UI tasks, so it is best avoided. The best accuracy for the cost on these two models comes from `medium`, which is therefore the suggested default.